**I expected `setting.id` after updating a group's plugin access**

*Using Anthropic's Python SDK on Claude Enterprise. What does the update call actually return?*

It returns a `plugin_installation_setting` object, which has no `id`. The Plugins API addresses a setting by the pair `(plugin_id, target)`. The target is the positional argument:

```python
client = anthropic.Anthropic()

setting = client.organization.plugins.installation_settings.update(
    "rbac_group_01F3xQqQzXyWvUtSrQpOnMlK",
    plugin_id="plugin_01Hq3vX8kZcN2mB7pR4tY9wL",
    installation_preference="available",
)
print(setting.plugin_id, setting.installation_preference)
```

Besides `type`, the object carries `plugin_id`, `target`, `installation_preference`, `created_at` and `updated_at`. For a group, `target` looks like `{"type": "rbac_group", "rbac_group_id": "rbac_group_01F3xQqQzXyWvUtSrQpOnMlK"}`. The call works on organization-owned plugins and needs an Enterprise Admin API key with `write:plugins`.